Every HTTP `400` lands in a "bad request, fix the payload" log at a craft brewery group, so its developer spent an hour rereading a plugin upload for the company's Claude Enterprise organization that had worked the day before. The payload was not the cause: the brewery's customer-managed encryption key, which encrypts plugin version files, was unavailable.

The Plugins API reports an unavailable key with one of two `error_code` values, `cmek_key_disabled` or `cmek_key_network_blocked`. Both carry status `400`, so the status alone cannot separate them from other `400` errors such as `scan_failed`. This Python check looks at the code as well:

```python
def key_unavailable(status, error_code):
    return status == 400 and error_code in (
        "cmek_key_disabled",
        "cmek_key_network_blocked",
    )
```

When it returns `True`, send the alert to whoever can restore the encryption key.